**What's a "Covered Model", practically speaking? The term came up while I was picking models on Claude Models on Google Cloud (Anthropic managed) under ZDR.**

For your purposes, it's a model that comes with a retention requirement. Covered Models, a group that includes Claude Opus 5.6, require 30-day data retention on Claude Models on Google Cloud (Anthropic managed). The exception is an organization that qualifies to use them under zero data retention (ZDR). Having a ZDR arrangement doesn't settle that question, since an arrangement might not apply to every model. Your Anthropic account representative can tell you whether you qualify.

If the answer is no, two routes remain. Run the workloads that need ZDR on a model that doesn't have the 30-day requirement, or look at the other ways to use a Covered Model.